A bike-share operator's engineer is writing a runbook for making a new station-status server reachable by Claude. The tunnel software runs on three hosts' worth of infrastructure managed through Argo CD, and her draft covers only the first cluster.

Adding a route (a name mapped to an internal server) to an MCP (Model Context Protocol) tunnel in Claude Enterprise takes four steps:

1. Check that the proxy's server certificate covers the route's new hostname.
2. Map the name to the server.
3. Check the proxy settings, which all routes share.
4. Apply the change to the running tunnel stack.

These steps have to be followed on each cluster or host that runs the tunnel stack, so the runbook repeats them for every cluster. Because the deployment uses Argo CD, she also adds a line at the top: turn off automated sync for these steps.